# Comparison: Waiting Leads and Quiet Leads in Lead Follow-Up for GoHighLevel

Lead Follow-Up for GoHighLevel, a MakeBox plugin in the Claude marketplace, treats two kinds of stalled conversation separately. A waiting lead is expecting an answer from the user. A quiet lead has stopped answering. Each case has its own skill, a named part of the plugin built for one kind of task.

| | `find-waiting-leads` | `revive-quiet-leads` |
|---|---|---|
| Leads it finds | Those waiting for an answer | Those who stopped answering |
| What it produces | Each lead's last message and how long they have waited | One short message per lead to bring them back |
| Typical questions | Who is waiting, whom the user forgot to answer, unanswered messages | Cold, dead, old or ghosted leads |
| Sending | Described as finding leads | Sends only after approval |

The two skills differ in how far they go. As described, `find-waiting-leads` locates the leads and supplies context, while `revive-quiet-leads` both locates its leads and writes to each one.

A third skill, `write-follow-ups`, supplies the reply that a waiting lead needs. It writes a reply or follow-up to a lead or a customer, one or many, in the form of an SMS or email. The sequence is to write the message, show it for approval, send it from GoHighLevel, and then check delivery.

What `revive-quiet-leads` and `write-follow-ups` share is the approval step. In both, the message goes out after the user has approved it.